The `/v1/deployments` path on `api.anthropic.com` accepts a JSON body that creates a Claude Managed Agents (beta) scheduled deployment. Four headers go with it: the API key, version `2026-10-21`, the beta value and the content type. Agent and environment IDs are passed as strings.

```bash
curl -fsSL https://api.anthropic.com/v1/deployments \
  -H "x-api-key: $ANTHROPIC_API_KEY" \
  -H "anthropic-version: 2026-10-21" \
  -H "anthropic-beta: managed-agents-2026-04-01" \
  -H "content-type: application/json" \
  -d @- <<EOF
{
  "name": "Hourly monitor",
  "agent": "$AGENT_ID",
  "environment_id": "$ENVIRONMENT_ID",
  "async_tools": {"type": "enabled"},
  "initial_events": [
    {"type": "user.message", "content": [{"type": "text", "text": "Run the hourly check."}]}
  ],
  "schedule": {"type": "cron", "expression": "0 * * * *", "timezone": "America/New_York"}
}
EOF
```